**The 500-character input limit on Claude-made widgets**

At most 500 characters can be given at once to a home screen widget that accepts text. The destination may be Claude, a connected app, or an allowed site, and the input sheet in the Claude app states which, so passwords, verification codes, and similar sensitive details are best kept out. Besides typing in that sheet, a user can choose "Send to widget" from the share or text menu of another app. This applies to some custom widgets in Claude for Android, a beta feature on Pro, Max, and Ultra plans.